**Q: My docs agent is listed for workflows in Claude Managed Agents. Does the lead get to delegate to it directly as a bonus?**

It doesn't. `workflows.predefined_agents` and `subagents.predefined_agents` are independent, and adding an agent to one never adds it to the other. Put the agent in both lists to make it reachable both ways:

```json
{
  "multiagent": {
    "type": "multiagent_20261001",
    "subagents": {
      "type": "enabled",
      "predefined_agents": ["agent_01J8XkN5uT3vHpLqRfWdY2"]
    },
    "workflows": {
      "type": "enabled",
      "predefined_agents": ["agent_01J8XkN5uT3vHpLqRfWdY2"]
    }
  }
}
```

You don't have to learn two formats, because both lists accept the same entry forms and follow the same rules. The bare ID string shown above is shorthand for an `agent` entry with that `id`. Managed Agents is in beta (`managed-agents-2026-04-01`), and Amazon Bedrock doesn't accept the `multiagent_20261001` type.